Polling a daily usage report more often does not turn it into a real-time feed. A platform team that wants a wall display of current Claude Code activity should look at Claude Code's OpenTelemetry integration, the option to consider for real-time monitoring. Reports built on per-day totals, such as yesterday's sessions and commits per developer, are the job of the Claude Code Analytics API, which offers daily aggregates only and can't return real-time metrics.